Leading digits in a Google service account's unique ID cannot be relied on for matching, since the ID is opaque and lacks any stable prefix. That number is what Google places in the `sub` claim of the identity tokens that Cloud Run, Compute Engine or GKE workloads present when federating to the Claude API through Workload Identity Federation (WIF). With nothing dependable at the start of the value, a prefix comparison cannot single out the intended account. For this reason an Anthropic federation rule for Google tokens must never use `subject_prefix` and should set the full ID in `claims.sub`.